**Limiting a Claude API response to one tool call at most**

Several `tool_use` blocks can arrive in one Messages API response, since calling multiple tools together (parallel tool use) is allowed by default. Code that wants zero or one call per response can switch this off. With the `auto` type, a model such as Claude Opus 5.6 still decides whether to call a tool, but calls no more than one. In Python, the `tool_choice` value sets `disable_parallel_tool_use`:

```python
tool_choice = {"type": "auto", "disable_parallel_tool_use": True}
```